**Q: When Anthropic's test selection service ran out of memory, I'd guess swapping the allocator sorted it out. Did it?**

It did nothing, according to Sachin Malhotra's September 2026 account. In March, after the sharding patch in February, the process behind Anthropic's test impact analysis service reached its memory limit by mid-afternoon on most weekdays. The team looked for quick fixes and found only four bugs. The allocator swap was a quick hack made while trying to optimize garbage collection, which Malhotra said wasn't really the solution. The team also didn't want to risk memory profiling a singleton (a service running as a single instance) that was already under heavy load. Restarting the service bought less than a day.